While planning a move from the Claude Code SDK to its renamed successor, the Claude Agent SDK, engineering lead Hana comes across an old note from a colleague. It warns that the new SDK ignores settings files on disk unless told otherwise, and she has set aside a day to patch every call.

The note describes something that was true only briefly. Claude Agent SDK v0.1.0 changed the default of `settingSources`, the `query()` option that governs filesystem settings, so that none were loaded. That change was then reverted. Today, omitting the option loads user, project, and local settings, as the Claude Code CLI does, so this part of the migration needs no action.

Hana drops the task and spends the time on breaking changes that still apply, such as the Python rename of `ClaudeCodeOptions` to `ClaudeAgentOptions`.